An `"expired"` result type in the Claude API's Message Batches API calls for one action: resubmit the request. The value appears in `result.result.type`, and `result.custom_id` says which request in the batch of asynchronously processed requests it refers to. This Anthropic Python SDK loop flags such results, with `message_batch` as the object returned when the batch was created.

```python
import anthropic

client = anthropic.Anthropic()

for result in client.messages.batches.results(message_batch.id):
    if result.result.type == "expired":
        print(f"[{result.custom_id}] Expired - resubmit")
```